A freelance developer building a price checker for a bike shop configures only two browser tools and misspells one of them as `tripple_click`. He has two questions: what happens to the tools he never mentioned, and will the typo be quietly ignored?

In the Claude Messages API, `BrowserToolsetConfigs` holds the per-member configuration for `browser_toolset_20260801`, where a member is a single tool such as `scroll` or `wait`. Every member is an accepted key, and a member's defaults apply wherever its key is absent. The tools he skipped keep their defaults.

The typo will not slip through. Unknown keys are rejected, because the set of fields is this toolset version's complete member set, and a name outside that set matches no member. The fix is to use the exact member name, `triple_click`, which is also the `name` on that tool's `tool_use` blocks.